An open-source spreadsheet copilot has a settings screen with a model dropdown and a checkbox labeled "narrate each step." The maintainer needs to know when to enable the checkbox for users connecting through Anthropic directly, Google Cloud, or Microsoft Foundry.

The checkbox maps to progress updates, notes Claude writes between tool calls. They are shown on the Messages API by setting `thinking.display` to `"updates"` with the beta header `thinking-display-updates-2026-08-18`. One list of nine models applies, in beta, to the Claude API, Claude Models on Google Cloud (Anthropic managed), Claude Models on Google Cloud (Google managed) and Microsoft Foundry (hosted on Anthropic):

- Claude Fable 5.2, Fable 5.1 and Fable 5
- Claude Mythos 5.2 and Mythos 5.1
- Claude Opus 5.6 and Opus 5.5
- Claude Sonnet 5.6 and Sonnet 5.5

Microsoft Foundry (hosted on Azure) has a shorter list and needs its own rule.